After a day of demos, Kwame has only rough jottings such as "reporting too slow, decision end of Q1, wants technical demo." His manager expects tidy, consistent call records in Salesforce, and rewriting the notes takes up his evening.

Claude in Chrome, available to all paid plan users, does this in two stages once he is logged into Google Calendar and Salesforce in Chrome. First it lists the external meetings that it found, each with its Salesforce match and a status such as "Ready to log" or "Needs input." Kwame then gives a quick summary for each call. Claude turns the summary into a draft activity log with a Subject, a Type, a Related To value and a Description, which holds the discussion points and the next steps. He reviews the batch before any record is created.